**Questions and answers about Enterprise Data Controls on Claude Platform**

*How does an organization get Enterprise Data Controls?*
They arrive together with Enterprise Frontier Safeguards (EFS), the beta Zero Data Retention offering for eligible organizations that use Claude's most capable models. On Claude Platform, accepting the EFS and Enterprise Data Controls terms grants both. An Organization Admin accepts the terms from the Programs page in the Claude Console, once Anthropic has confirmed that the organization is eligible.

*What do the controls let you change?*
There are two options for Anthropic-managed storage, the default arrangement in which Anthropic stores encrypted copies of a workspace's prompts and responses. You can use a customer-managed key, or you can turn off Anthropic Human Review, the review of flagged cases by people at Anthropic.

*What is a customer-managed key?*
It is an encryption key that your organization holds in its own key management service and that is used to encrypt your data.

*Is that key limited to Anthropic-managed storage?*
No. A customer-managed key works with Anthropic-managed storage and also with EFS. With EFS, using your own key is the recommended choice, and an Anthropic-managed key is the alternative.

*Which option relates to Access Transparency?*
Both do. Using a customer-managed key can turn on Access Transparency, and so can turning off Anthropic Human Review. Either one on Anthropic-managed storage can do it.

*Does using these controls put a workspace on EFS?*
It doesn't. EFS requires a bucket that you own, so a workspace on Anthropic-managed storage is outside EFS whichever controls it uses.